A developer at a catering company wants an automatic rule that stops Claude from pressing the Delete button in an old ordering program. When he inspects a requested click, he finds only a pair of coordinates, with no hint of which button lies underneath.

This limit comes with `confirm`, the function that the SDK calls before every action of the computer toolset (the beta computer use class in Anthropic's TypeScript SDK and Python SDK 1.12.0 or later). `confirm` sees the action and its input, but it doesn't see the screen. A person watching the desktop can see what sits at the point Claude wants to click. A workable pattern is to have `confirm` approve screenshots automatically and send every click and every `type` action to that human operator, whose answer decides whether the action runs.